**Q: If I rerun Step 2 of the clinical-trial-protocol skill, it silently overwrites my existing foundation file, doesn't it?**

It does not overwrite without asking. When `waypoints/02_protocol_foundation.md` already exists, Step 2 of the clinical-trial-protocol skill in anthropics/healthcare has Claude warn you and offer a choice:

```
Warning: Phase 2 appears to be already completed.
Files exist: waypoints/02_protocol_foundation.md
Would you like to:
  1. Skip Phase 2 and continue to Phase 3
  2. Regenerate Phase 2 (will overwrite existing content)
  3. Exit
```

Option 1 moves on to Phase 3, and option 3 exits. Option 2 regenerates the foundation and replaces what is already in the file, so any edits you made there would be overwritten if you pick it.